Edge case handling and prompt efficiency both test Claude's ticket routing under harder conditions than usual. For edge case handling, build a test set of unusual or complex tickets and aim for routing accuracy of at least 80 percent. Prompt efficiency applies where minimizing token count is crucial: vary the amount of context provided, measure accuracy at each level, and aim for at least 90 percent when Claude receives only the ticket title and a brief description.